While drafting a plan to move a pull-request review bot from direct Messages API calls to Managed Agents, an engineer lists what has to survive the move. One item is a report explaining why a reused prompt prefix was not read from the cache.

That report relies on cache diagnostics, the Claude Platform feature that compares consecutive requests and names the first part that differed: the model, the system prompt, the tools or the message history. Managed Agents does not support it. The `diagnostics` object works only with the Messages API, at `/v1/messages`, on the Claude API and on Claude Models on Google Cloud (Anthropic managed).

The plan should mark the report as unavailable for anything running on Managed Agents. Calls that stay on the Messages API keep it by passing each previous response's `id` as `diagnostics.previous_message_id`.